**Getting an organization's project tag keys from the command line**

To retrieve project tag keys from a shell without an SDK, an eligible Claude Enterprise organization can send a plain GET request with an organization-level Admin API key scoped to `read:project_tags`. Because curl doesn't add the beta header automatically, the command includes it; leaving it out yields `404`.

```bash
curl https://api.anthropic.com/v1/organizations/apps/project_tag_keys \
    -H 'anthropic-version: 2026-10-21' \
    -H 'anthropic-beta: ce-project-tags-2026-10-09' \
    -H "Authorization: Bearer $ANTHROPIC_API_KEY"
```

This command calls the Claude Admin API's beta List Project Tag Keys endpoint.